A reporting associate is waiting for the workbook that a valuation agent prepares for a fund's limited partners (LPs). He needs to know where the file will appear, and his manager wants to know which part of the agent is allowed to create it.

Both answers point to the `publisher` tier of the Valuation Reviewer managed-agent template in Anthropic's anthropics/financial-services repository. The README labels `publisher` the Write-holder. It has the `Read`, `Write` and `Edit` tools and no connectors, and it does not touch the untrusted valuation packages that general partners provide. Neither of the other two tiers has `Write` or `Edit`.

The file it produces is:

```
./out/lp-pack-<fund>.xlsx
```

Here `<fund>` is a placeholder for the fund. The README adds that LP reports require IR (investor relations) and CCO (chief compliance officer) sign-off outside this agent.